# Questions and answers: types in the Claude API's Organization reference

**What values can `OrganizationRole` take?**
It has nine. In alphabetical order they are `"admin"`, `"billing"`, `"claude_code_user"`, `"developer"`, `"managed"`, `"membership_admin"`, `"owner"`, `"primary_owner"` and `"user"`.

**Which error mentions roles?**
The code `rbac_role_not_found` does. It comes with HTTP status 404 and means that no RBAC Role (role-based access control role) with the given ID was found. The error refers to a role looked up by ID, whereas `OrganizationRole` is a fixed list of strings.

**What is a details object?**
Each of the five Organization error codes has its own object type, which appears in the error's `details` field and carries the `error_code`. For the 404, the type is `RBACRoleNotFoundErrorDetails`:

```json
{ "error_code": "rbac_role_not_found" }
```

**What are the other four details types?**
`APIKeyRequesterUnconfirmedErrorDetails` goes with `api_key_requester_unconfirmed`, at HTTP 403. `ChangeOutcomeUnknownErrorDetails` goes with `change_outcome_unknown`, at HTTP 503. `ConcurrentMembershipChangeErrorDetails` accompanies `concurrent_membership_change`, at HTTP 409. `OrgMemberLimitExceededErrorDetails` accompanies `org_member_limit_exceeded`, at HTTP 400.

**Do any of the five codes share a status?**
No. They use 400, 403, 404, 409 and 503, one status for each code.

**How do the type names relate to the codes?**
Each of the five type names spells out the words of its code without underscores and ends in `ErrorDetails`. The abbreviations API and RBAC are written in capitals.